**Someone mentioned that Rogo made its own finance benchmark. What's in it, and is it closed-book?**

It is called BigFinance Bench, and it is open-book. Rogo operates an AI platform for investment banks, private equity firms, and other financial firms, and it built the benchmark to replicate financial work. BigFinance Bench contains 928 open-ended research tasks written by finance professionals, covering valuation, comparables, M&A, earnings quality, and screening. In Rogo's evals, models work open-book with tools, just as someone in finance would. Anthropic describes the benchmark in its article "How to evaluate new models" as an example of building an eval from real work.